**So my support bot runs on Claude Managed Agents and its ticketing MCP server just rejected our credential. What are my options, and when does it try connecting again?**

The decision is yours. After a connection or authentication error for a Model Context Protocol (MCP) server, a Claude Managed Agents (beta) session stays usable, and you can respond in one of three ways: block further interaction, trigger a credential rotation, or let the session carry on without that server's tools. With a rejected credential, rotation is the option aimed at the cause. As for timing, the platform retries the connection the next time the session moves from `session.status_idle` to `session.status_running`.